**Comparing hotels on public and private wholesale rates in Claude**

Someone who wants to search for hotels from Claude and compare them using both public rates and private wholesale rates can find a plugin for that purpose in the Claude marketplace, which is hosted on claude.com. The plugin is named Brek - Hotel Wholesale Booking, and it can be added to Claude from its marketplace page.